**If a contractor's IAM policy covers one workspace, will the Claude Console show only that workspace?**

We use Claude Platform on AWS, and I was going to add console access to an otherwise tightly scoped role.

Don't count on the IAM scoping carrying over. A Claude Console session spans the entire organization rather than a single workspace, and some Console pages skip IAM action checks. On those pages, both Claude Console roles, Admin and Developer, can view organization-wide usage, cost, and rate limits regardless of what the principal's IAM policies allow.

The control point is `AssumeConsole`, the IAM action that permits signing in to the Claude Console. Reserve it for principals who may see and act on the whole organization. If the contractor doesn't meet that bar, leave the action out of the role.